`fallbacks` is a server-side beta parameter of the Claude API that names a fallback model for refused requests. On a policy decline, the API re-runs the same request on the fallback model inside the same call. The feature is opt-in, so a refused request that lacks the parameter simply stops. Code that calls Claude Fable 5.2 (`claude-fable-5-2`) should include `fallbacks` by default. The Batches API rejects the parameter, it is unavailable on Amazon Bedrock, Vertex AI and Microsoft Foundry, and it is not listed for Claude Platform on AWS.